# Glossary of Labels in the Claude Design Move

These terms appear on screen while work moves from standalone Claude Design (claude.ai/design, closing December 14, 2026) into Claude.

**Artifact.** What Claude creates when you start a design, design system, or slide deck. A standalone project becomes one when it's moved.

**Artifacts page.** The page in Claude that some accounts see as Library. It also lists up to 300 of your most recent unmoved projects, which open in the standalone version and work there until it closes.

**Design system menu.** The menu where moved design systems appear while you make designs and slide decks in Claude.

**"View design systems."** An item in the Claude Design menu on the Artifacts page that shows all moved design systems.

**"Set as default."** The choice in a design system's menu, reached through "View design systems," that Owners use to pick the organization's default.

**"View last move."** A Claude Design menu item that shows the latest organization-wide move, even an old one. A reason shown there may no longer be current.

**"It's too large. Make it smaller."** The message on the standalone check card, which tests whether a design system can move, when the whole design system is too big. It appears in place of a file list. Remove unneeded files, starting with duplicates in the uploads folder, and check again.

**"Can't move this design system."** A check card message that sometimes comes with no reason. Save the files with "Download design system," try "Check again" later, and contact support if the design system still can't move.